The claude-md-improver skill, from Anthropic's CLAUDE.md Management plugin, closes its update guidelines with a Validation Checklist that Claude goes through before finalizing a change to a CLAUDE.md file. It has six items:

- [ ] Each addition is project-specific
- [ ] No generic advice or obvious info
- [ ] Commands are tested and work
- [ ] File paths are accurate
- [ ] Would a new Claude session find this helpful?
- [ ] Is this the most concise way to express the info?